**I saw something called Wingify in the Claude marketplace. What is it actually for?**

Wingify is a plugin listed in the Claude marketplace for teams that run experiments and testing campaigns. According to its listing, it helps those teams do three things directly from Claude: analyze how their experiments are performing, review behavior insights, and manage testing campaigns. The listing presents it as a way to optimize digital experiences from inside Claude and, in its own words, to "supercharge your CRO workflow." Its tools cover campaign creation, campaign reports, sample size calculation and feature flag management, so experiment analysis and campaign management sit in the same plugin.